**Q: We manage Claude Desktop on 3P with raw JSON and plists, no UI. What does the entry for the local Microsoft 365 connector look like?**

Add an entry to `managedMcpServers` with the `server` field set to `microsoft365`:

```json
{
  "name": "Microsoft 365",
  "server": "microsoft365",
  "tenantId": "DIRECTORY_TENANT_ID",
  "clientId": "APPLICATION_CLIENT_ID_FROM_STEP_1"
}
```

Replace the `tenantId` placeholder with your Directory (tenant) ID. Replace the `clientId` placeholder with the Application (client) ID of the Microsoft Entra app registered for local mode, not the remote connector's app. All four fields are required, and `name` is the unique display name that users see in connector settings. An entry that mixes `server` with `url`, `transport`, or `command` is rejected.